**Option 2: Manual Setup of a custom GitHub App (Claude Code Action)**

"Option 2: Manual Setup" is one of two routes that the Claude Code Action setup guide (`docs/setup.md` in anthropics/claude-code-action) gives for creating your own GitHub App instead of installing the official Claude app. It is meant for people who would rather configure the app by hand or who need custom permissions. For a personal app, you start at https://github.com/settings/apps. For an organization, you start in that organization's settings. In both cases the next action is to click "New GitHub App".